The house style guide of a greeting-card publisher runs to several pages and lives in its own file. Whenever a developer tests a Claude API request from the terminal, she copies the whole guide into the request, and her copy keeps falling behind the editors' latest version.

In the Anthropic CLI, `ant`, an `@path` reference solves this: writing `@` followed by a file's path inlines that file's contents into the request. It works in two places. One is a request body passed on stdin, which `ant` accepts as YAML. The other is a structured flag value.

With a reference such as `@style-guide.md` in her stdin body in place of the pasted text, the request picks up the file's contents when the command runs. The editors keep one file, and her test requests stop carrying a stale copy.